# Forum answer: "Can I still make Claude Sonnet 5.6 call one specific tool?"

**The question.** My Python SDK code on Claude Sonnet 5 sends `tool_choice={"type": "tool", "name": "get_weather"}`. What is the equivalent on `claude-sonnet-5-6`?

**The answer.** No setting guarantees the call. Claude Sonnet 5.6 returns a 400 error for the `tool` and `any` types, with the message `tool_choice: type "tool" and "any" are not supported for this model.` Token counting requests fail the same way. Code that comes from Claude Sonnet 4.6, Sonnet 4.5, Sonnet 4, Haiku 5.5 or Haiku 4.5 needs the same fix as yours.

The old setting splits into a prompt instruction and a strict schema:

```python
client.messages.create(
    model="claude-sonnet-5-6",
    max_tokens=1024,
    # turn on strict tool use
    tools=[{**tool, "strict": True} for tool in tools],
    tool_choice={"type": "auto"},
    messages=[
        {
            "role": "user",
            "content": "What's the weather in Paris? Use the get_weather tool.",
        }
    ],
)
```

The second sentence of the user message tells the model when to use the tool. Under `auto`, Claude Sonnet 5.6 can still reply without calling it, so add a branch for that outcome.

`strict: true` switches on strict tool use. Each object in the tool's schema also needs `additionalProperties: false`. Only a subset of JSON Schema is supported, so review the keywords in the schema and update the code that reads the response.

Adjust two things before you ship this sample. The list comprehension marks every entry in `tools` as strict, while a real request should mark only the tools that need it, and the MCP, computer use and browser use toolsets don't accept the flag at all. The sample also sets no effort level. Choose one, such as `output_config={"effort": "medium"}`, and give `max_tokens` room for thinking, or the response can end before the tool call appears.